**I've pulled an `org_domain_sso_enforcement_updated` record from the Claude Compliance API. How do I work out what the setting was before and after?**

The record, returned by `GET /v1/compliance/activities`, has four boolean fields that give both states for both surfaces:

- `claudeai_sso_enforced`: whether single sign-on is required on claude.ai after the change.
- `console_sso_enforced`: whether it is required on the Console after the change.
- `previous_claudeai_sso_enforced`: whether it was required on claude.ai beforehand.
- `previous_console_sso_enforced`: whether it was required on the Console beforehand.

Compare each pair. If `previous_console_sso_enforced` is `false` and `console_sso_enforced` is `true`, single sign-on became required on the Console for the verified domain named in the record's `domain` field.